A ticket on a concert venue's chatbot backlog says only that Claude API calls should use version `2026-10-21`. The Go developer who picks it up needs to know which library release to install and what to type in the import lines.

The answer is version 2.0.0 of the Anthropic Go SDK, the first to use API version `2026-10-21`. The SDK ties its API version to its major version: requests use whichever API version was current when that major version was released. The module path, which is the name Go uses to fetch and import the library, is `github.com/anthropics/anthropic-sdk-go/v2`.

```bash
go get github.com/anthropics/anthropic-sdk-go/v2
```

```go
import (
	"github.com/anthropics/anthropic-sdk-go/v2" // imported as anthropic
	"github.com/anthropics/anthropic-sdk-go/v2/option"
)
```

The library requires Go 1.25 or later. Upgrade steps are in the guide titled "Migrating to API version 2026-10-21".